Approval cards in Cowork got different keyboard shortcuts in Claude Desktop v18.35363.2 (2026-12-04), for third-party deployments. On most of these cards, Ctrl+Enter (Cmd+Enter on macOS) allowed once and Esc declined. Enter by itself stopped being a shortcut there, and so did the number keys.